**Getting "Insufficient scope: Activity Feed" right after our linked Console org accepted the EFS terms. Shouldn't it work now?**

Your key probably predates the acceptance. Once a linked Claude Console organization accepts the Enterprise Frontier Safeguards (EFS) terms, the Compliance API is on, but Console Admin API keys created earlier can fail with "Insufficient scope: Activity Feed" or "Key not restricted to the organization".

Create a new Console Admin API key (`sk-ant-admin01-...`) in the Claude Console. It can read your organization's activity. It is restricted to your organization, so it can't read other organizations under the same parent.

As a check, call the Admin API's Get Compliance Settings endpoint with the new key. A `state.type` of `enabled` in the response confirms that the Compliance API is on.